**Guide: telling apart the data efforts of Pacific Community Ventures**

Pacific Community Ventures (PCV) is a community development financial institution (CDFI) with several data efforts that differ in whose data they use and whom they serve. Their status below is as Chief Data Officer Sachi Shenoy and CEO and President Bulbul Gupta reported it to Anthropic in June 2026.

**If the data is PCV's lending history alone,** the effort is PCV's own financial model, which uses a machine learning classifier trained on nothing else.

**If the data belongs to one other CDFI,** the effort is a customized financial model. PCV is helping a cohort of CDFIs build these, and each is trained only on that lender's historical data.

**If the data is pooled from many CDFIs,** the effort is the data commons, launched in June 2026. CDFIs across the country were invited to contribute de-identified historical lending data so the pool reaches adequate volume. Training a much larger predictive financial model on the combined sets is the planned next step. Gupta said the bigger thing PCV is building toward is a national financial model designed for underserved entrepreneurs and communities, made from CDFI data "rather than borrowed from anyone else."

**If the aim is stronger data and AI capabilities at another mission-driven investor,** the program is the Radiant Data Hub, which Shenoy oversees. It focuses on peer CDFIs and is open to others doing similar, mission-aligned work.

**If the information is PCV's internal knowledge,** the effort was still a wish. Shenoy said she would love to build an internal knowledge base with Claude, so that everyone at PCV can self-serve a historical data point or a statistic for a report.